The Usage and Cost Analytics API (beta) on Claude Platform provides per-user cost breakdowns for Claude Code. Call its cost endpoint with these query parameters:

```text
products[]=claude_code&group_by[]=actor
```

For cost by API key, group by `api_key_id` in place of `actor`. A separate API, the Claude Code Analytics API, also reports estimated costs per user, together with productivity metrics.